**`is not for plugins outside policy to change`**

This text appears in an error thrown by `$.env.set` inside a Claude Code mod, which is code a plugin adds through a hooks module. It comes from the built-in guard, the part of Claude Code that can refuse a mod's calls. The mod tried to change an environment variable that the guard refuses. Fix it by removing that `$.env.set` call from the mod.